**Q: Attack surface analysis from the Claude Security plugin finished. Where's the output, and which file do I open?**

Look in `CLAUDE-SECURITY-<timestamp>/`, inside the folder where you started Claude Code. The attack surface analysis in the Claude Security plugin writes the same report files there as a scan does. The one to read is `CLAUDE-SECURITY-RESULTS.md`. It reads either `verified` or `unverified`, and an `unverified` report says why. Check its Coverage section too, which states what each stage left out. For more depth, each stage of the analysis has a folder of its own holding that stage's report, full lists and evidence.